**On a retry, what does the generator get to see: just its last draft?**

It gets all of its earlier drafts, but only the newest feedback. The Claude Cookbook's evaluator-optimizer loop (December 2024) has one LLM call generate and another evaluate. After any verdict other than PASS, its Python code builds a context string and passes it to the next generation:

```python
context = "\n".join(
    ["Previous attempts:", *[f"- {m}" for m in memory], f"\nFeedback: {feedback}"]
)

thoughts, result = generate(generator_prompt, task, context)
```

Here `memory` is the list of every result generated so far, each written after a dash under "Previous attempts:". The variable `feedback` holds the evaluator's most recent critique, so feedback from older rounds isn't included.